Three days before the quarter's evaluations close, an HR business partner named Tomás needs two things: a list of colleagues who are late, and enough background to write a fair assessment of one of his own reports.

Both are covered by the performance review features of the Windmill HR connector for Claude, which links Claude to the Windmill performance review platform. According to its marketplace listing, the connector can track review cycles and show who is done and who still needs a nudge. Tomás can ask, "Who hasn't finished their reviews in the Q3 cycle?" When he turns to drafting, the connector can pull full context for the review: feedback, 1:1 notes, and AI recaps, which are weekly AI-generated summaries of an employee's work.